Halfway through a long run, an archivist at a regional museum notices that the agent cataloguing donated photographs has the wrong decade. The museum's developer built the tool as one request followed by a wait, so the archivist can neither see progress nor correct the mistake until the run ends.

Claude Managed Agents, currently in beta, is built for this kind of back-and-forth, because all communication with it is event-based. An application does three things with a session. It opens the session event stream to follow what the agent is doing. It sends events to direct the agent, which includes interrupting or redirecting the session while it runs. And when the session pauses for input, the application answers it. The archivist's correction about the decade becomes an event sent into the running session, and the stream shows how the agent proceeds.